**`document.url` in Office agents session reconstruction**

`document.url` is an OpenTelemetry span attribute, emitted by Office agents to a custom collector, that identifies the file being worked on. In direct provider deployments (Amazon Bedrock, Google Vertex AI, or a gateway), it is read after the spans have been filtered by `session.id`. It is one of the steps for attributing activity to a user in a mode where spans include neither `user.email` nor `user.account_uuid`.